Copy.ai co-founder Chris Lu described a change in publishing pace among customers of the go-to-market AI platform, which uses Claude to help marketing teams generate content. "We're seeing customers go from publishing one blog post a month to a blog post a day," he said in Anthropic's case study. Lu called it "a massive difference in terms of content output and potential marketing impact."